During testing of a hotel chain's Android app, QA engineer Sofia asks what should happen when a guest finishes talking to support and closes the screen. The developer isn't sure which shutdown calls are required and where each belongs.

The Zoom plugin's lifecycle guide for the Zoom Contact Center Android SDK, hosted in Anthropic's knowledge-work-plugins repository, lists three actions for ending and cleanup, each with its own condition:

1. End the engagement with `endChat` or `endVideo` when needed.
2. Call `logoff()` when the app needs to stop callbacks.
3. Call `releaseZoomCCService(key)` in teardown paths such as `onDestroy`.

The first two depend on the situation: whether an engagement should end, and whether callbacks should stop. The third is tied to a place in the code, the teardown path. Sofia can check that the screen's `onDestroy` contains the release call.